**Scopes for a cleanup tool**

*About to request a key for a tool that removes project documents and files through the Compliance API. Is there a different permission per resource type?*

A single scope covers them. Delete chat, Delete file, Delete project document, and Delete project all require `delete:compliance_user_data`.

That scope is separate from `read:compliance_user_data`, which covers retrieval. The two are granted separately when the Compliance Access Key is created, so holding the read scope doesn't give a key the ability to delete. Ask for the delete scope explicitly.

Both scopes exist only on Compliance Access Keys (`sk-ant-api01-...`) created in claude.ai for a Claude Enterprise organization. An Admin API key (`sk-ant-admin01-...`) can't call these endpoints and gets 403 Forbidden. Every successful delete made with the scope is permanent.